One data handling limit applies uniformly across Claude Managed Agents, covering all of its sub-features. Memory stores, which are in beta and give agents persistent memory that survives between sessions, fall under it as well. It is separate from the zero data retention (ZDR) status, for which self-hosted Managed Agents under Legacy ZDR is an exception. The uniform limit is that Managed Agents sub-features, memory stores included, are not eligible for HIPAA.